**I need Claude Tag to call an API that has no key, and separately to open pages on a website. Same setting?**

No, these are two different settings on the Claude Tag admin page at `claude.ai/admin-settings/claude-tag`.

For an API that has no credential, add its domain to a bundle, which is a named set of connectors, repositories, domains, plugins, and instructions. On the bundle's page, use **Add > Domain** under **What's in it**.

For opening pages on a site, in an Anthropic-hosted environment, use **Environment** on the **Advanced** tab. That tab appears on the **Slack** page, which holds the settings for every workspace and channel, and on an individual workspace's or channel's page.